To keep an agent's downloaded skills and its tools' files in a location of your choosing, create that directory first and start the worker second. The order matters, since the `ant` CLI worker for self-hosted Claude Managed Agents (beta) requires the directory to be in place when it starts. The flag that names this location is `--workdir`, and its default value, `.`, means the directory the worker was launched from.